**Q: If a target doesn't break out R&D, the S&P Global Corp Dev tear sheet just puts "N/A" in that row, yes?**

No. When R&D expense isn't separately reported, S&P Global's tear-sheet skill tells Claude to write "Not separately disclosed" in that row of the Corporate Development (Corp Dev) tear sheet's Financial Summary, rather than "N/A". The reason given is that the absence is itself informative. It suggests that R&D may be embedded in COGS (cost of goods sold) or SG&A (selling, general and administrative expenses). R&D gets particular emphasis in this tear sheet type, because the skill reads R&D intensity as a signal of how much of the target's value is in IP versus services.